**Our eval harness shares an organization with production. How do I make its calls leave the committed priority capacity alone?**

Send the eval calls with `service_tier="standard_only"`. On the Claude Messages API, that value limits a request to standard tier capacity, so it doesn't draw on your Priority Tier commitment. Leaving the parameter out won't do this, because the default, `"auto"`, uses Priority Tier capacity whenever it's available. With the Anthropic Python SDK:

```python
client = anthropic.Anthropic()

message = client.messages.create(
    model="claude-opus-4-8",
    max_tokens=1024,
    messages=[{"role": "user", "content": "Hello, Claude!"}],
    service_tier="standard_only",
)
print(message.usage.service_tier)
```

The printed value shows the tier assigned to the call. This setting matters only for organizations with an existing Priority Tier commitment, as service tiers are legacy and new commitments aren't sold.